# Briefing: reading feature support from `anthropic_models`

**What it is.** `anthropic_models` is a data source in the Anthropic Terraform provider, which is public beta software. It returns Claude models in `items`, and each item has a `capabilities` object that reports what the model supports.

**How much it fetches.** The optional number `max_items` caps the count of items fetched. A value of 0 does not mean an empty result: with 0, as with no value, all items are fetched. The configuration below fetches without a cap and lists the models that support the Batch API.

```hcl
data "anthropic_models" "uncapped" {
  max_items = 0
}

output "batch_models" {
  value = [
    for m in data.anthropic_models.uncapped.items : m.id
    if m.capabilities.batch.supported
  ]
}
```

**Inputs and outputs.** Acceptance of image content blocks appears in `image_input`, and of PDF content blocks in `pdf_input`. Citation generation is under `citations`. Structured output, JSON mode and strict tool schemas share the single key `structured_outputs`.

**Keys with options.** The available effort (reasoning_effort) levels are in `effort`, the supported thinking type configurations are in `thinking`, and the available context management strategies are in `context_management`.

**A name that can mislead.** `capabilities.code_execution` does not say whether a model has the code execution tool; that answer is in `server_tools.code_execution`. The top-level key says whether code that the model runs in that tool can call the other tools in the request. Programmatic tool calling is one such case, and dynamic filtering for web search and web fetch is another.